The supplier-bid contract in the claude-for-manufacturing plugin requires every value to be what the supplier stated, together with where they stated it. A bid that quoted a lot price has no unit price on the record, and a bid that said nothing about the quality clauses has not accepted them. Under the plugin's `absent-is-not-zero.md` rule, a field the supplier did not supply is null and is listed in `fields_missing`. It is never zero, never a default and never "probably included."